**Q: My Sentry triage agent on Managed Agents isn't getting data out of Sentry. What should I check for each symptom?**

The debugging table in the Sentry triage quickstart's `skill.md` lists likely causes. `mcp_egress_blocked_error` points to `allow_mcp_servers: true` missing from the environment's `networking`. A session that never calls a Sentry tool has a missing `mcp_toolset`, an `mcp_server_name` that doesn't match the `mcp_servers` entry, or tools disabled in the Console. A 403 from Sentry inside a tool result means the grant lacks **Inspect Issues & Events** and **Seer**, or the organization rejects user-bound OAuth tokens. A session parked waiting for confirmation has a tool whose `permission_policy` is `always_ask`. Scheduled runs have no one to answer, so set it back to `always_allow` and re-pin the deployment.